Scouting notes written by staff drive the advice in a fantasy football app. The interface has no room for references, so the developer has always sent the notes with attribution switched off. Now the team wants live injury news from the web in the same answers.

The notes go to the Claude API as `search_result` blocks, which carry a developer's own text with a source and title. Normally a request can have citations enabled on all of these blocks or disabled on all of them, and only a mix of the two is an error. Enabling the web search tool in the same request removes the disabled option: every `search_result` block must then have citations enabled.

For any Messages API request that includes web search, the developer adds this field to each scouting note's block:

```json
"citations": { "enabled": true }
```

Requests without web search can keep citations off throughout.